# How to track unfinished blocks when you parse the stream yourself (Python)

A request that enables Resumable Messages can pause in either mode, streamed or not, and all of its responses include `stop_details`. The feature is in beta on Claude Platform (header `resumption-2026-10-08`), offered under your agreement with Anthropic, such as the Commercial Terms of Service, plus the Beta Services section of the Service Specific Terms.

The response field `incomplete_content` shows the cut-off block from its start, but a raw stream leaves that field unfilled and signals the cut with an event field instead. The SDK's streaming helpers shift the block from `content` to `incomplete_content` for you. Without them, exclusion is your job.

1. Watch each `content_block_stop`. If it has `"incomplete": true`, record its `index` so that the block stays out of `content`.
2. Keep reading. After the final `content_block_delta` and the flagged stop event, a paused stream still sends `message_delta` and then `message_stop`.
3. Take the token from `message_delta`, under `delta.stop_details.resumption`.

```python
def scan(events):
    """events: parsed data payloads of one streamed response."""
    excluded, token = set(), None
    for event in events:
        if event["type"] == "content_block_stop" and event.get("incomplete"):
            excluded.add(event["index"])
        elif event["type"] == "message_delta":
            resumption = event["delta"]["stop_details"].get("resumption") or {}
            if resumption.get("type") == "available":
                token = resumption["token"]
    return excluded, token
```

Dropping the unfinished block doesn't lose its beginning when the turn resumes. The resuming request's stream issues a fresh `content_block_start` for the block and sends it again from the first character: deltas marked `"replayed": true` come first, and deltas marked `"replayed": false` follow with the new output.